**Q: Surely thinking blocks produced before our switch to Claude Opus 5.6 are grandfathered in? The chats began on Claude Opus 5.5.**

They aren't. The prefix check on Claude Opus 5.6 verifies that the `system` prompt, `tools`, and messages ahead of a returned thinking block are unchanged. For a conversation coming from Claude Opus 5.5, Claude Sonnet 5.5, or Claude Sonnet 5.6, it also covers thinking blocks from before the switch, so an edit can fail right away.

Other starting models behave differently. A conversation from Claude Opus 5, 4.8, 4.7, 4.6, 4.5, 4.1, or Claude Sonnet 5 can fail the check only if it already holds blocks from a model with preserved thinking, such as Claude Opus 5.6.